**`X-Amzn-Bedrock-Service-Tier` header in Claude Code**

`X-Amzn-Bedrock-Service-Tier` is the request header that carries Claude Code's service tier, the Amazon Bedrock option that trades off cost against latency. Its value comes from `ANTHROPIC_BEDROCK_SERVICE_TIER`. Claude Code adds the header to every Invoke API request from a session that has the variable, with one exception: its model access checks. Setting the variable changes nothing for requests to the Mantle endpoint or requests through a Claude apps gateway.